# The tunnel certificate object in the Claude Tunnels API

In the Claude API, a tunnel certificate is a CA certificate attached to a tunnel, and the type that describes it is `BetaTunnelCertificate`. The Get Tunnel Certificate endpoint returns this object. Both are part of the Tunnels API, a research preview served under `/v1/tunnels` that may change without a deprecation period. It takes the place of the Admin API endpoints at `/v1/organizations/tunnels`, which stay available for a migration window.

## What a successful response contains

When the request returns status 200, the JSON body has these fields:

| Field | Example value |
|---|---|
| `id` | `"id"` |
| `tunnel_id` | `"tunnel_id"` |
| `fingerprint` | `"fingerprint"` |
| `created_at` | `"2019-12-27T18:11:19.117Z"` |
| `expires_at` | `"2019-12-27T18:11:19.117Z"` |
| `archived_at` | `"2019-12-27T18:11:19.117Z"` |
| `type` | `"tunnel_certificate"` |

The first three example values are placeholders. The fields whose names end in `_at` are timestamps, and `type` labels the object as `"tunnel_certificate"`.

## Headers that accompany the request

Get Tunnel Certificate accepts three named headers, each listed as optional. Two are plain strings, `anthropic-version` and `anthropic-workspace-id`. The third, `anthropic-beta`, is an array of `AnthropicBeta` values. Its optional label comes with an exception, because the Tunnels API requires the value `mcp-tunnels-2026-06-22` in `anthropic-beta`. A client that reads `BetaTunnelCertificate` objects therefore includes `anthropic-beta: mcp-tunnels-2026-06-22` in its requests.